**Which model handles which role in the Cookbook's sub-agent recipe**

Reading earnings PDFs and orchestrating the overall analysis are separate jobs in the Claude Cookbook recipe "Using Haiku as a sub-agent," and each job has its own model. Extraction requests made through the Anthropic Python SDK go to Claude Haiku 5.5, whose model ID is `claude-haiku-5-5`. The orchestrator, which writes the instructions that the extraction sub-agents follow, is Claude Opus 5.5, requested as `claude-opus-5-5`. A sub-agent call looks like this:

```python
MODEL_NAME = "claude-haiku-5-5"
response = client.messages.create(model=MODEL_NAME, max_tokens=2048, messages=messages)
```